A pull request for a real-estate firm's slide-deck collector adds a separate handler for each wording of "missing" that the author has met. The reviewer counts five branches and wonders how many more will appear.

For generated files and artifacts, the Claude Compliance API's 404 message depends on the endpoint, the ID's form and what is missing:

- The generated-file metadata endpoint returns `Generated file not found`.
- The generated-file content endpoint returns `Generated file content not found` or `File content not found`.
- Either generated-file endpoint can also return `File not found` or `Chat conversation not found`.
- Either artifact endpoint returns `Artifact version not found`.

All of these share one fix, which starts by looking up the originating chat with Get chat messages. One handler is enough. It should match status 404 and `error.type` `not_found_error`, because message text might be reworded, and treat a bare `Not found` separately as an authentication or path problem.